**Q: I'm wary of AI-written reports because I can't tell where the claims come from. I heard Claude's Research links back to the originals. Does it?**

Yes, according to Anthropic. Its May 1, 2025 announcement of advanced Research, the mode in which Claude investigates a request and compiles a report, says that when Claude incorporates information from sources, it provides clear citations that link directly to the original material. Anthropic's stated purpose for this transparency is that you can use Claude's research findings with confidence, knowing exactly where each insight originated.